Matching people by email address seemed easiest, so a law firm's professional development tool joined Claude course records to its roster that way. Then one record arrived with an empty address and matched nobody.

In a Claude Academy enrollment from the Admin API, the `actor` object describes who enrolled. For a member, `actor.type` is `user_actor`, and `actor.email_address` holds the member's verified email address or `null` when they have none. The tool can join on `actor.user_id` instead, because it's the same user ID that the Admin API's List members call returns.

```json
"actor": {
  "type": "user_actor",
  "user_id": "user_01J3K4L5M6N7P8",
  "email_address": null
}
```

Both `user_id` and `email_address` exist only on a `user_actor`. Anthropic can add other actor types, so the firm's code should check `actor.type` before it reads either field.